# Case study: three workspaces, one empty Activity Feed

An organization on Claude Platform has access to Enterprise Data Controls (in beta) and Enterprise Frontier Safeguards (EFS). An engineer wants to know whether anyone at Anthropic has viewed its data, so she reads the Compliance API Activity Feed for `anthropic_access` events, the records that Access Transparency produces. Nothing comes back. Access Transparency is not on for the entire organization, so the result has to be read workspace by workspace.

**`research`: customer-managed key attached last month.** Attaching the key turned on Access Transparency for this workspace automatically, and it can't be turned off. The empty feed shows no access by Anthropic personnel for everything Access Transparency covers. One caveat remains: an event can arrive up to 2 business days after the access, so a view from yesterday might be missing.

**`sandbox`: no changes.** EFS is off, no customer-managed key is attached, and Anthropic Human Review is still on. Access Transparency turns on one workspace at a time, so `sandbox` gets no records from what happened in `research`. Silence here is not evidence either way.

**`production`: EFS with customer-owned storage in Amazon S3.** Turning on EFS enabled Access Transparency for the workspace. On Claude Platform, however, data in customer-owned storage currently has no Access Transparency record, and the empty result says nothing about that data. The engineer turns to AWS CloudTrail in the company's own AWS account to see what it records about Anthropic's calls to the bucket.

**A variation.** Had the company offered EFS to its own customers, different Access Transparency rules would apply, limited to the organization carrying those customers' traffic.